A freelance developer counts six outbound dialing operations his client's app must perform for each branch office, and he assumes he has to request six permissions. He wants to confirm before filling in the app's settings.

Four scopes cover the six endpoints at each Zoom Phone Outbound Calling level (account, site, user or common area), according to the Zoom plugin's granular OAuth scopes reference in anthropics/knowledge-work-plugins. One read scope covers both getting the outbound calling countries and regions and listing the exception rules. One update scope covers both updating the countries or regions and updating an exception rule. The write scope adds an exception rule, and the delete scope deletes one.

At the site level, for instance, `phone:read:site_outbound_calling_rule:admin` is listed for both read endpoints and `phone:update:site_outbound_calling_rule:admin` for both update endpoints. Each scope also has a `:master` form.